`workspace_id` and `aws_region` in the Anthropic Terraform provider block both describe an existing workspace when you use Claude Platform on AWS (`platform = "aws"`). The first holds the workspace's ID, such as `wrkspc_01AbCdEf23GhIj`, and the second holds the AWS region of that same workspace, such as `us-west-2`. Your first workspace is created in the AWS Console, so do that before filling in either argument.